To learn whether raising Claude's effort setting will help a given task, Anthropic suggests looking at how performance moves against cost as effort changes. If the curve stays flat, and the evaluation is not saturated, the task is probably not bound by thinking compute and more effort brings no benefit. Getting that curve requires measuring the application across a sweep of effort levels, advice that appears under "Understand your task shape" in "Reducing cost and improving performance with Claude Platform".